**`build-wheel-check.yml`**

`build-wheel-check.yml` is a pre-merge workflow in the anthropics/claude-agent-sdk-python repository, home of the Claude Agent SDK for Python. It is triggered by pull requests that touch the build scripts, `pyproject.toml`, or the publish workflow. The workflow dry-runs the full build matrix, meaning every wheel target, and verifies before merge that each resulting wheel contains the Claude Code CLI that is bundled with the package.